**Q: Hi all, newbie here! Our Claude chatbot sometimes points customers to a policy page and sometimes doesn't. Is there a name for measuring that, and a number to aim for?**

Yes, it's called citation provision relevance. The metric tracks two properties of the links or sources a Claude support chatbot offers: how frequently they appear and how relevant they are. The target is to provide relevant sources in 80 percent of the interactions where additional information could be beneficial.

That condition defines what you count. A customer asking about the particular insurance needs of an electric vehicle could benefit from a source link, so that interaction is part of the measurement. An exchange where extra material wouldn't help falls outside the 80 percent.